**Our alerting marks a workflow run as failed the moment any thread logs `session.error`. On-call says many of those runs complete. Who's right?**

On-call is. In Claude Managed Agents (beta), `session.error` appears on the failing thread's stream when something the session depends on breaks, such as the model, an MCP server, credentials, or billing. The event alone doesn't end a run.

The run ends over it only if two things happen: the failure makes one of the run's threads fail, and the workflow lets that thread failure end the run. The result is then an `error` with `program_error`. Base the failed flag on `result` in `workflow_run.status_ended`, and remember that `completed` can still hide failed work on individual threads.